Applying for Enterprise Frontier Safeguards (EFS) comes first for any company that wants to offer it to Claude customers but isn't yet approved to use EFS itself. Offering it, which is in beta, takes Anthropic's approval as well. To ask about that, the company contacts its Anthropic account team, or the Anthropic sales team (https://claude.com/contact-sales) if it has no account team. Use of EFS for the company's own team's work follows a separate path, getting EFS for its internal organization.